**Briefing for deal teams: provisions that triage-nda flags in an NDA**

Counterparties sometimes send non-disclosure agreements (NDAs) that do more than protect information. The triage-nda skill in the legal plugin of Anthropic's knowledge-work-plugins repository gives Claude a list of problematic provisions to flag, and its classification rules say when an NDA becomes RED, the class for significant issues.

**Restrictions on people and competition.** An NDA should contain neither employee non-solicitation nor non-compete provisions. Either one embedded in the document makes it RED.

**Restrictions on dealing.** Exclusivity, which restricts either party from entering similar discussions with others, is flagged. Standstill or similar restrictive provisions are flagged as well, unless the context is M&A. Both are RED when they lack appropriate business context.

**Rights over information.** An NDA should not grant any intellectual property rights, so any IP assignment or license is flagged. A residuals clause should be absent. If one appears, it should cover only information retained in the unaided memory of individuals, and it should not reach trade secrets or patented information.

**Audit rights.** The skill describes these as "Unusual in standard NDAs" and flags them.

Basic terms can also make an NDA RED without any added provision. One case is a unilateral NDA where a mutual one is required, or an NDA running in the wrong direction for the relationship. Another is missing critical carveouts, especially the exclusions for independent development or legal compulsion. A third is an unreasonable term, meaning 10+ years, or perpetual without trade secret justification. One such condition is enough for the classification.

Qualified legal professionals should review the skill's analysis before it is relied upon, since it is not legal advice.